**`waitForSDK(timeout = 10000)`**

`waitForSDK` is a helper in the Zoom plugin for Claude that fixes a race condition in the Zoom Video SDK for Web: with `<script type="module">` and the CDN build, the SDK may not be loaded yet. The helper polls every 100 ms until the CDN global `WebVideoSDK` is defined and rejects with 'SDK failed to load' once the timeout passes. It is awaited before `createClient()`.

```javascript
function waitForSDK(timeout = 10000) {
  return new Promise((resolve, reject) => {
    if (typeof WebVideoSDK !== 'undefined') {
      resolve();
      return;
    }
    const start = Date.now();
    const check = setInterval(() => {
      if (typeof WebVideoSDK !== 'undefined') {
        clearInterval(check);
        resolve();
      } else if (Date.now() - start > timeout) {
        clearInterval(check);
        reject(new Error('SDK failed to load'));
      }
    }, 100);
  });
}

await waitForSDK();
const ZoomVideo = WebVideoSDK.default;
const client = ZoomVideo.createClient();
```